**Inspecting a capture with no API traffic**

Checking that recorded conversations are usable should be possible before anything reaches the Claude API. The Python replay tool for preserved thinking, the feature that binds thinking blocks to their conversation on models such as Claude Fable 5.2, is built that way. Invoked bare, `drop_block_probe.py` displays what it would do and stops. Adding `--dry-run` validates the capture as well as printing the plan, still without sending. The explicit go-ahead that permits real requests is `--yes`:

```text
python3 shared/preserved-thinking-migration/drop_block_probe.py captures/ --yes --json probe.json
```